Before recommending an automated review command to her team, a platform engineer wants to know which shell commands it is permitted to run. She opens `.claude/commands/review-pr.md` in the GitHub repository anthropics/claude-code-action, which defines the `review-pr` command for reviewing a pull request. The answer sits in the frontmatter, the metadata block at the top of the file:

```
---
allowed-tools: Bash(gh pr comment:*),Bash(gh pr diff:*),Bash(gh pr view:*)
description: Review a pull request
---
```

The `allowed-tools` line lists three GitHub CLI commands, each wrapped in a `Bash(...)` entry that ends in `:*`, with commas between the entries. They are `gh pr comment`, `gh pr diff` and `gh pr view`. No other tool appears on that line, so she can report exactly these three entries to her team.